**I set `ANTHROPIC_SMALL_FAST_MODEL_AWS_REGION` for Claude Code on Amazon Bedrock and nothing changed. Why?**

On Amazon Bedrock, that variable needs a companion. It overrides the AWS region for the Haiku-class model, but it takes effect only if `ANTHROPIC_DEFAULT_HAIKU_MODEL` or the deprecated `ANTHROPIC_SMALL_FAST_MODEL` is set as well. When neither is present, Bedrock runs Claude Code's background tasks on the default Sonnet model or the primary model, in the session's region, so the Haiku region override does nothing.

Set `ANTHROPIC_DEFAULT_HAIKU_MODEL`, the model ID that the `haiku` alias resolves to, alongside the region variable. Prefer it over `ANTHROPIC_SMALL_FAST_MODEL`, which is deprecated. The region override also applies when you use Amazon Bedrock Mantle.